In Claude Managed Agents, the server can decide call by call whether a tool runs, is denied, or waits for your approval. This covers agent tool calls and MCP tool calls alike, and the permission policy that provides it is named `auto`. To see how a particular call was judged, read the `evaluation` field next to `evaluated_permission` on its `agent.tool_use` or `agent.mcp_tool_use` event.